A self-employed furniture restorer has to deliver a repaired cabinet to a client on the other side of a border on Thursday, then catch a flight home that evening. He has two crossings to choose from and no idea how long either line, or the airport, will take.

The Borders plugin in the Claude marketplace, made by system operator, is described as covering these questions. According to its listing, Borders provides "Border and airport waits now, the usual week, when to leave and which crossing to take." For the restorer, that maps onto four things: the current wait at the border and at the airport, what waits look like in a usual week so he can judge a Thursday, a time to set off, and a choice between his two crossings. The listing is at https://claude.com/marketplace/plugins/borders.